**`Dangerous rm operation on critical path: <path>` for `/Volumes`, `/media` and `/mnt`**

`Dangerous rm operation on critical path: <path>` is the reason Claude Code shows when an `rm` targets `/Volumes`, `/media` or `/mnt` itself, whether or not the `rm` is recursive. Critical paths are directories that Claude Code protects from `rm` and `rmdir`, and they include every direct child of the filesystem root. This reason appears in place of the mounted drive prompt's reason, `Dangerous rm operation on mounted drive path: <path>`, which covers listed paths beneath those directories such as `/Volumes/USB`.